**A nightly review job that suddenly refuses to start**

Priyanka maintains a scheduled job that has Claude Code review an open pull request each night. After an upgrade, the job refuses to run, although the same command typed in her terminal simply asks her a question.

The command is `claude ultrareview`, and Claude Code 2.1.309 (October 22, 2026) changed it to require workspace trust. On a terminal it asks for that trust, and without a terminal it refuses. A script has two ways through. The first is the `--trust-workspace` flag, which takes no value, so a PR number or base branch goes before it:

```bash
claude ultrareview 482 --trust-workspace
claude ultrareview main --trust-workspace
```

The second is an environment variable:

```bash
CLAUDE_CODE_DISABLE_ULTRAREVIEW_TRUST_CHECK=1 claude ultrareview 482
```

Priyanka adds the flag after the PR number in her job.